A boutique consultancy closes a handful of deals each month. Its operations manager has heard that an algorithm can work out which marketing efforts deserve credit and wonders whether to adopt one.

That approach is data-driven attribution, where attribution means deciding which marketing touchpoints get credit for a conversion. According to the performance-report skill in Anthropic's marketing plugin, the data-driven model assigns credit algorithmically based on conversion patterns, and it gives the most accurate representation among the six common models the skill compares. Its limitation is that it requires significant data volume. Specifically, it needs high conversion volume to be statistically meaningful.

A few deals a month is the kind of volume that this warning concerns, so the accuracy advantage may not hold for the consultancy. The skill suggests position-based (U-shaped) attribution as a reasonable middle ground for most B2B companies.